**The `audio_chunks` list in the sentence-by-sentence pattern**

`audio_chunks` is the Python list that stores one finished audio segment per sentence in the Claude Cookbook's ElevenLabs voice assistant notebook. For each sentence of the `claude-haiku-5-5` reply, the chunks streamed by ElevenLabs text-to-speech (`audio_gen`) are written to an `io.BytesIO()` buffer, and the buffer's bytes are appended to the list. At the end, `b"".join(audio_chunks)` combines the segments for playback.

```python
audio_chunks = []

# for each sentence
sentence_audio = io.BytesIO()
for chunk in audio_gen:
    sentence_audio.write(chunk)
audio_chunks.append(sentence_audio.getvalue())

# after all sentences
combined_pcm = b"".join(audio_chunks)
Audio(combined_pcm)
```